The `cold-start-interview` skill of the litigation-legal plugin (Anthropic's anthropics/claude-for-legal repository) takes two flags, declared in its front matter:

```
argument-hint: "[--redo | --check-integrations]"
```

`--redo` runs the whole interview again and overwrites the practice profile CLAUDE.md. `--check-integrations` re-scans the available MCP connectors and refreshes the profile's `## Available integrations` table while skipping the full interview. The second flag is intended for use after a new connector is set up, such as DMS, document storage, Gmail, scheduled-tasks or CLM.